**Per-message effort on Claude Fable 5.1: a steering advantage**

Per-message effort, the Claude API beta that sets a new level through a `system` message, has a second benefit on Claude Fable 5.1 besides keeping the prompt cache. It steers this model more reliably than a change to the top-level effort value between requests. After a top-level change, the conversation still contains replies that Claude Fable 5.1 wrote at the previous level, and the model tends to stay consistent with those replies.